`search-ads-manage` is the skill in the Windsor.ai for Search Ads plugin for Claude that makes confirmed changes on Google Ads and Microsoft Ads (Bing Ads) through Windsor.ai. It can pause or enable campaigns, ad groups, ads and assets. It can also set budgets, bids, max CPC (cost per click), target CPA (cost per acquisition) and ROAS (return on ad spend).